**A monthly breakdown by charge code**

Dana runs finance operations at an engineering consultancy. Each month she emails team leads asking how much Claude work went to which charge code. Her company is on Claude Enterprise and already labels projects with a tag, a reporting category such as `cost_code`, whose values are codes like CC-1042.

The Spend by tag page answers her question directly. A Primary Owner, an Owner, or a custom role with Analytics view and Billing view access opens Organization settings > Spend > Usage > Spend by tag. Choosing `cost_code` in the "Group by" menu lists each value with its split between projects and chats and sessions. The "Period" and "Product" menus narrow the results, and "Export CSV" downloads them. The data runs through the end of yesterday in UTC, so today's work isn't there yet.